Overnight, a news archive tags thousands of old articles through the Claude API. The engineer writing a savings proposal has access to the usage and cost reports for this workload and asks whether to present results as percentages, to be cautious.

With those reports in hand, each lever's savings ceiling (the most it could save) is quoted as a dollar range and labeled `measured`. For example, the batch ceiling is 50% of the spend on standard-tier traffic nobody is waiting on. If the reports and a conversation with the team put that traffic at $1,800 to $2,200 a month, the line reads: "Batch ceiling: $900–$1,100/mo, `measured`."

The label tells readers that the figure rests on reported spend rather than on inference from code. Percentages are for cases with only app-side `usage` logs or a bill total, and relative buckets are for a pure code read.